Tools in a Java tool loop are registered on the request itself, beside the model and the user message. For the Claude API's beta tool runner in the Java SDK, `.addTool(getWeather)` sits on the inner `MessageCreateParams` builder together with `.model(...)`, `.maxTokens(...)` and `.addUserMessage(...)`. That request is wrapped in `ToolRunnerCreateParams`, where the iteration cap is set as a long. Passing the wrapper to `client.beta().messages().toolRunner(...)` produces the `BetaToolRunner`.

```java
MessageCreateParams request = MessageCreateParams.builder()
    .model(Model.CLAUDE_OPUS_5_6)
    .maxTokens(1024)
    .addUserMessage("What's the weather in San Francisco?")
    .addTool(getWeather)
    .build();

BetaToolRunner runner = client.beta().messages().toolRunner(
    ToolRunnerCreateParams.builder()
        .initialMessageParams(request)
        .maxIterations(10L)
        .build());
```